**Our Ruby signatures reference `Type::OrSymbol` and `Type::TaggedSymbol` on Anthropic's beta Managed Agents classes, and a few RBS files use `type_`. What happens to them in Ruby SDK v2?**

Those aliases disappear wherever the enum module was removed. In Ruby SDK v2, for Claude API version 2026-10-21, that means required fields with only one possible value.

For Sorbet, both aliases are gone and the field is a `Symbol`. `OrSymbol` also allowed a `String`, so `.new(type: "text")` no longer type-checks. Drop the keyword or pass `:text`:

```ruby
Anthropic::Beta::Sessions::BetaManagedAgentsTextBlock.new(type: :text, text: "Hello Claude!")
```

For RBS, each such class loses its `type_` alias, and the field's type is the literal, such as `:text`.